Two questions come out of a planning meeting for a ski resort's guest-services chatbot built on the Claude API. The developer wants to know what Claude can do beyond answering a plain question. The resort manager wants to know which version of Claude to pay for.

Claude Platform answers them in two different places. For the developer, the Features overview is where all Claude capabilities can be browsed, among them tools, context management and structured outputs. For the manager, the Models overview compares Claude models by capability and cost.

The model decision ends up as one value in each Messages API request. In the team's Ruby SDK code it is the `model` argument:

```ruby
message = client.messages.create(
  model: Anthropic::Model::CLAUDE_OPUS_5_6,
  max_tokens: 1000,
  messages: [
    { role: "user", content: "How should I dress for a first ski lesson?" }
  ]
)
```